Agent IDs, if an MCP server wants them for workload authorization grants (WAG), should include every agent that calls the server in a multiagent session. An inline agent uses the identity of the session's agent. A server may ask for a workspace ID too: supply the workspace where the sessions run, knowing that it covers all current and future agents in it. WAG lets a Claude Managed Agents agent call an MCP server as itself and is a by-request Claude API beta.